# How claude.ai imports depend on the Claude CLI binary in Claude Desktop on 3P

Claude Desktop on third-party (3P) is the mode in which the app works with your organization's own inference provider. Its import wizard copies claude.ai conversations and projects into the app. Each claude.ai import runs through the Claude CLI binary, the helper program that also runs your conversations.

Unless your organization deploys the offline installer, that binary arrives separately from the app. Claude Desktop downloads the version it needs when you start a new conversation or task. A computer can therefore have the app installed and still lack the binary version that an import requires.

## Version 4.23118.0 or later

If the needed version is missing when you click **Import**, the app tries to download it first. The wizard shows **Downloading the program that converts your chats…** while you wait.

## Versions before 4.23118.0

Two messages on these versions can mislead you:

- **Importing a claude.ai export needs a newer version of this app** appears only before 4.23118.0, and you don't need to update or reinstall the app. Close the wizard, send any message in a new conversation or task, and wait for Claude's reply. The reply can be slow while the current binary downloads. Then open the wizard again.
- **That doesn’t look like a claude.ai export** can appear after you click **Import** on the **Review** step, and the export can still be valid. Have the app download the current binary, then import the export again. If you got the export by signing in to claude.ai, fetch it again first, because closing the wizard deletes it.